**Q: A customer left us one star over a late part. What structure does the review-reputation skill in Anthropic's Small Business plugin use for a reply to something like that?**

The skill's negative-review pattern has four parts, in order. First, name the specific thing that went wrong, such as "You waited nine days for a part" instead of "we're sorry for your experience," so the reviewer sees they were read. Second, say what changed, but only if something genuinely did. If nothing has, that part is skipped, and no policy is invented. Third, move the conversation offline with a real route, meaning a name and a number, not "please contact us." Fourth, stop. The reply carries no policy explanation and no context about how busy the season was.